The login server at a shipyard publishes its addresses in files that the developer of a dry-dock booking tool would rather leave untouched. He wants a place on Claude's side to say which addresses to use instead.

Claude Enterprise offers that as **Tunnel OAuth configuration**, a connector setting for an MCP server reached through an MCP tunnel. The setting holds the OAuth URLs itself, so the authorization server's metadata and the MCP server's `/.well-known/oauth-protected-resource` stay as they are.

It works with dynamic client registration or with your own OAuth client. When the Owner switches it on, the form selects **Your own OAuth client**. The authorization server still needs a route through the tunnel.

The cost is a new connector: shipyard planners who were already connected have to connect again, so he warns them before the Owner adds it.